**Why a local MCP server won't connect to Claude Tag**

Suppose a developer runs an MCP server on a laptop over stdio, or has it packaged as a desktop extension, and wants the team's Claude to use it. The connection isn't possible in that form, because each Claude Tag session lives in an Anthropic-hosted cloud sandbox rather than on that laptop. The server first has to be hosted remotely, at a URL reachable over the internet. Only a remote endpoint of that kind can be added to Claude Tag as a custom MCP server.